**Choosing Bundler commands to trace Claude calls in Ruby**

Which commands prepare a Ruby application for tracing Claude calls depends on what it already has. A `Gemfile` that names `anthropic` calls for `bundle update anthropic`, while one without that gem calls for `bundle add anthropic`. Either way, the goal is the latest Anthropic Ruby SDK. When the OpenTelemetry SDK isn't in use yet, printing spans to the console also takes the `opentelemetry-sdk` gem:

```bash
bundle add opentelemetry-sdk
```